**If my GitHub connection goes missing, will my Claude Code on the web routine get switched off right away? Also, can I diff a cloud session against something other than its base branch?**

As of the Claude Code 2.1.274 release, the routine isn't switched off at once. When the owner's GitHub connection is missing, a routine skips the run and retries for up to 72 hours. Previously it was turned off at the first failed check. On your second question, yes: the same release added a "Compare against" branch picker to a cloud session's diff view. With it you can diff the session's changes against any branch, where the view had been limited to the base branch.